**A test script can't reach the API that Claude itself is using**

Aisha builds a chatbot and asks Claude, in a Code session in Claude Desktop on her Mac, to run her test script. The script calls `api.anthropic.com` and fails to connect, even though Claude keeps answering her in the same session.

The network sandbox explains it. Where the sandbox is running, it is restricted to the hosts that the administrator lists in `allowedEgressHosts`. Claude Code's own inference connection runs outside the sandbox, but her script runs as a shell command. A shell command or HTTP hook that calls the inference provider, `api.anthropic.com`, or the organization's OTLP collector needs that host in the list.

Aisha asks her administrator to add `api.anthropic.com` to `allowedEgressHosts`. On a Claude apps gateway, and before Claude Desktop 19.28495.0, the key goes by its earlier name, `coworkEgressAllowedHosts`.